The head of IT at an engineering firm assumed that six departments meant six separate Claude Enterprise setups, and he dreaded configuring each one. He didn't need to. The default is a single Claude Enterprise organization, the boundary around members, groups, settings, and data, unless one of three situations applies:

- Business units need their own contracts with Anthropic.
- The company runs distinct identity providers that can't be joined into one shared sign-in.
- One part of the company must be walled off from another's data, by regulation or contract.

None of these described his firm, so one organization fit. His controls stay in one place, groups handle the separation between departments, and each later rollout decision gets made once rather than once per organization.